**Do the dollar amounts in Anthropic's elapsed-time results include search and sandbox fees?**

No. They cover model tokens only, at Claude Opus 5.5's public list prices, and the evaluation harness's tools add no charges.

Prompt caching is built into the pricing, billed as for a customer who sets a cache breakpoint at the end of every request and uses the 5-minute cache lifetime. Under that scheme, a request reads the previous request's prompt from the cache and writes whatever is new. Two cases write the entire prompt instead: the first request of an attempt, and any request that starts more than 5 minutes after the one before it started.